**The quantitative standard for comments on an eval set**

The quantitative standard applies to anything said about the input set of a Claude app's eval when it is presented for approval. A comment should rest on counts, named cases or measured scores. "Looks reasonable" fails the standard because it is an impression with nothing behind it to check. A remark such as "9 of the 36 cases involve attachments, and `invoice-scan` is the only image" meets it, as does quoting a score that was actually measured.